# Code review: moving a session resource lookup to Claude Platform on AWS

A teammate is porting a shell script that calls Get Session Resource, the beta Claude API endpoint that reads one resource of a Managed Agents session, to Claude Platform on AWS. The submitted version is:

```bash
curl https://aws-external-anthropic.$AWS_REGION.api.aws/v1/sessions/$SESSION_ID/resources/$RESOURCE_ID \
    -H "Authorization: Bearer $ANTHROPIC_API_KEY"
```

**The URL is right.** On Claude Platform on AWS the host is `aws-external-anthropic.$AWS_REGION.api.aws`, followed by the usual session and resource path.

**The credentials come from the direct API.** Anthropic's AWS example does not use an Anthropic API key. It signs the request with AWS SigV4, passing the access key pair through `--user` and the session token in `x-amz-security-token`.

**The version and beta headers were dropped.** The reference lists `anthropic-version`, `anthropic-beta` and `anthropic-workspace-id` as optional headers, the first and last as strings and `anthropic-beta` as an array of `AnthropicBeta` values. Even so, every example request for this endpoint sends `anthropic-version: 2026-10-21` with `anthropic-beta: managed-agents-2026-04-01`, and the AWS example uses the same two values as the direct one. Please restore them.

**The workspace header is missing.** The AWS example names the workspace with `anthropic-workspace-id`.

Suggested replacement:

```bash
curl https://aws-external-anthropic.$AWS_REGION.api.aws/v1/sessions/$SESSION_ID/resources/$RESOURCE_ID \
    -H 'anthropic-version: 2026-10-21' \
    -H 'anthropic-beta: managed-agents-2026-04-01' \
    --aws-sigv4 "aws:amz:$AWS_REGION:aws-external-anthropic" \
    --user "$AWS_ACCESS_KEY_ID:$AWS_SECRET_ACCESS_KEY" \
    -H "x-amz-security-token: $AWS_SESSION_TOKEN" \
    -H "anthropic-workspace-id: $ANTHROPIC_AWS_WORKSPACE_ID"
```